**Q: A new Zoom Meeting SDK for Linux release just came out and I maintain a bot built on the old one. What should I go through before upgrading?**

The Meeting SDK Linux scenarios guide in the partner-built Zoom plugin (part of the anthropics/knowledge-work-plugins repository) gives a five-step routine for SDK updates:

1. Read the release notes for breaking changes.
2. Check the header files for the actual method signatures.
3. Test compilation with `-Werror=deprecated`.
4. Update authentication if the release added new token types.
5. Verify that the raw data flow still works.

"Raw data flow" refers to the audio and video that the bot receives through SDK callbacks such as `onMixedAudioRawDataReceived` and `onRawDataFrameReceived`.